Pro, Max and Ultra subscribers who wanted Claude Code to receive events from a Model Context Protocol (MCP) server got a way to do so on December 16, 2026. The capability arrived in beta and required opting in. Claude Code 2.1.349 introduced it as subscribing to events from MCP servers, and Anthropic invited feedback on it at https://github.com/anthropics/claude-code/issues.